**Q: My support docs aren't finished. If I use S3 for the Claude Customer Support Agent's knowledge base, must every file be uploaded before I create it?**

No. According to the README for the Claude Customer Support Agent quickstart in anthropics/claude-quickstarts, files can also be uploaded after the Amazon Bedrock knowledge base has been created. What does come first when Amazon S3 is the source is the bucket: you need to create one as the place where your files will be uploaded. During knowledge base creation you also choose a location, and that location can be S3 buckets, folders or even single documents.